USD 600 of ad spend can go by with nothing learned if the three headlines being compared differ by only a word. That is the argument Anthropic's ad-manager skill, in the Small Business plugin, makes in its ad copy reference for treating each variant as a separate bet. When a business owner asks for just one ad instead of three, the skill has Claude supply that one ad and name the bet behind it.